**What should `connection_type` be for a plain login with Claude? I can't work out the right value.**

There is no value to set, because the parameter shouldn't be in the request. Signing in with Claude (currently beta) doesn't use these three authorization request parameters, so leave all of them out:

```
connection_type
connection_auth_target
user_profile_id
```

Omitting `connection_type` also affects what the person sees. A request with only sign-in scopes (`openid`, `email`, `profile`, `offline_access`) and no `connection_type` doesn't need an organization, so the approval page skips the organization choice. Set `scope`, preferably add a `nonce`, and send none of the three above.